Claude's Microsoft 365 connector can work on files in two places once its write tools are turned on: OneDrive and SharePoint. In either location, Claude can create a new file or update an existing one. File writing sits alongside the connector's email, calendar and mailbox actions, and like them it is offered to Team and Enterprise accounts after the required administrator approvals.